**Q: Before I roll the TestDino MCP server out to my team, what do we need, and how does it handle transport and login?**

TestDino's compatibility table sets out four components for its MCP server, the service connecting AI coding agents to TestDino test data. The AI agent can be any MCP-compatible client. The TestDino account must have workspace access with a project. Transport is remote MCP over HTTPS at `mcp.testdino.com`. Authentication is OAuth 2.1, which you complete by signing in with your TestDino account. If authorization fails during that step, TestDino's advice is to sign in with the correct TestDino account.